Model, system prompt, tools, MCP servers, skills: a Claude Managed Agents session depends on all five, and the platform packages them together in one unit. That unit is versioned, and it can be used again for further sessions. Its name is agent configuration. Whenever a session executes in Claude Managed Agents, an agent configuration is the thing that it runs.